Mei wants to summarize her hospital department's staff survey today, but the HR add-on that a colleague recommended isn't available to her. Her company's admin decides which add-ons people get, and she wonders whether she has to wait.

She can go ahead now. The add-on is the Human Resources plugin for Claude Cowork, and it is optional for engagement survey analysis. It ships with `/org-planning` and other org-health skills that are already structured to cluster open text, weight by frequency and draft an action plan, which makes them a useful starting point.

When an admin manages plugins and this one isn't available yet, Mei skips that step. She points Claude at the folder holding her survey export and asks it to theme the open-text responses, separate loud-minority comments from broad signal and write a one-page brief. The prompt works without the plugin.